A request to Claude Sonnet 4.6 (`claude-sonnet-4-6`) that enables shell commands carries 244 extra input tokens, as it would on any Claude 4.6 or earlier model. Claude 4.7 and later models and Claude Mythos Preview use 325 instead. In either case the tool use system prompt, a per-model charge that applies when any tool is present, is added separately. The 244 tokens are the cost of the bash tool definition in the Claude API.